The IT director of a mid-sized publisher runs a small, young security team. She worries that any serious guidance on securing AI agents will assume a far more developed organization and give her no realistic place to start.

Anthropic's guide "Zero Trust for AI agents" presents its framework in levels. It sets out a three-tier Zero Trust framework, where Zero Trust means trusting nothing, verifying everything, and assuming that breach has already occurred. The tiers are named Foundation, Advanced, and Optimized. Anthropic maps them to two properties of the organization: its maturity and its risk tolerance. The director would therefore weigh both how developed her security practice is and how much risk the publisher is willing to accept when she works out which of the three tiers fits.